Diego administers the AWS account of a regional hotel chain. A contractor asks him which host name and which credentials to use for checking on the chain's agent runs, and Diego wants to answer in terms of the AWS credentials he already hands out.

The relevant call is Get Session (Amazon Bedrock), the beta Claude API endpoint that retrieves a Managed Agents session. Anthropic's sample request goes to a regional host, `https://bedrock.$AWS_REGION.amazonaws.com`, and authenticates with AWS credentials through SigV4, AWS's request-signing scheme. In curl, the authentication part looks like this:

```bash
--aws-sigv4 "aws:amz:$AWS_REGION:bedrock" \
--user "$AWS_ACCESS_KEY_ID:$AWS_SECRET_ACCESS_KEY" \
-H "x-amz-security-token: $AWS_SESSION_TOKEN"
```

The region appears twice, once in the host and once in the signing string. Diego gives the contractor the region, an access key ID, a secret access key and a session token, which travels in the `x-amz-security-token` header.